**Q: `manifestDeps` in Claude Code plugin relevance: globs or regex? Case-sensitive?**

Regex, and case sensitivity differs between the two fields. `manifestDeps` is a signal under `relevance.signals` in a plugin's `marketplace.json` entry. It lets Claude Code suggest the plugin based on dependencies declared in package manifests Claude has read this session. Each entry pairs two JavaScript `RegExp` source strings:

- `file` is matched case-insensitively against the manifest file's path.
- `pattern` is matched case-sensitively against that file's contents.

```json
{ "file": "[/\\\\]package\\.json$", "pattern": "\"<SDK_PACKAGE>\"\\s*:" }
```

Because `pattern` respects case, spell the dependency name exactly as it appears in the manifest. The signal accepts up to 10 entries with each value at most 256 characters, and manifest files larger than 512 KB are skipped.